A real-estate listings company is preparing to offer Enterprise Frontier Safeguards (EFS) to brokerages on Claude Platform. Its cloud team proposes a shortcut: reuse one storage bucket for both of the company's Anthropic organizations, and attach a temporary encryption key now, then detach it later.

Neither half of the plan works. Once an organization attaches its bucket, that bucket is unavailable as customer-owned storage to every other Anthropic organization, so the second organization would need a different one. The key is a customer-managed key, which is optional in an EFS setup, and attaching it can't be reversed.

The team should decide which organization owns the bucket before attaching it. For a company offering EFS, setup takes place in the organization that carries customer traffic. If the team uses a key, it should attach only the one it intends to keep.